**Q: Our growth team keeps asking for funnel numbers in chat. What would hooking Amplitude up to Claude Tag give us, and whose login does it use?**

Once an admin connects Amplitude to Claude Tag, Claude can answer product-analytics questions in any channel where that connector is on. Typical questions cover funnel and retention numbers, event segmentation, what a particular user has done recently, and how large a cohort is. A teammate could ask how many users dropped off at the second step of a funnel and get the figure in the channel.

As for the login, Claude does not borrow any person's credential. It connects with its own credential, which it holds for your organization.